Finding out where a strategy's edge comes from is one task a Claude user can hand to a marketplace plugin, which reports performance by market regime and by indicator context. The same plugin handles two related jobs: comparing variants of a strategy side by side and building shared-capital multi-asset portfolios. These features are part of TextToQuant, which backtests trading strategies described in plain English.